Publishers who distribute a Claude Code plugin as a zip need the `sha256` value in their marketplace entry to match the file being served. To correct a mismatch, verify that the URL delivers the intended archive, calculate its digest with `Get-FileHash -Algorithm SHA256 my-plugin.zip` in PowerShell or `shasum -a 256 my-plugin.zip`, and update the entry with the result. These steps are the publisher's fix for `Plugin archive integrity check failed`.